**Claude Agent SDK: give agents a computer**

The Claude Agent SDK, Anthropic's collection of tools for building agents on top of Claude Code, follows a key design principle stated in Anthropic's September 29, 2025 article: "give your agents a computer, allowing them to work like humans do." Anthropic explains that with tools to run bash commands, edit files, create files and search files, Claude can take on non-coding work. Its examples are reading CSV files, searching the web, building visualizations and interpreting metrics.